**The `LIMITED DATA` flag and the ten-to-twenty target**

Ten to twenty items is how much study material a student should aim to supply when setting up the claude-for-legal Law Student Plugin from Anthropic. Falling short puts a `LIMITED DATA` flag on the practice profile and leaves the skills that depend on it thinner until more material comes in. Useful items are syllabi, papers, graded essays, past outlines, MBE (Multistate Bar Examination) sets and old exams, with same-professor exams singled out. The student hands these over during `/law-student:cold-start-interview`.